**I assumed the HTML report from my Claude eval loop always shows cost and latency. Mine only has the score. Is it broken?**

It is probably the lite report, which is working as intended. The `/claude-api hillclimb` loop has two report builders, full and lite, and the lite report shows only the primary metric.

With the lite report, the markdown status table carries everything else: the guardrail, performance, `$/run` and `spend` columns. That table has one row per round and sits at the top of `narrative.md`. For the same reason, a round's chat update under the lite report pastes the markdown table beneath the one-line headline, whereas with the full viewer a pointer to its Summary tab replaces the table.